`Authorization` and `x-api-key` are the two request headers that can carry admin credentials on Claude Platform. `Authorization` takes an Admin API key or an access token with the `org:admin` scope, written after the word `Bearer`:

```
Authorization: Bearer <credential>
```

An Admin API key has a second option, since it also works in the `x-api-key` header. Send an `org:admin` token through `Authorization`.